**What comes back after I update a Claude API user profile?**

*Do I only get a success flag, or the record itself? I'm writing a parser and need field names.*

You get the record. The beta Update User Profile endpoint, `POST /v1/user_profiles/{user_profile_id}`, returns a `BetaUserProfile` object. Its fields include `id`, `type`, `access_type`, `name`, `metadata`, `external_user_details`, `policy_attestations`, `enforcement_status`, `enforcement_actions`, `programs`, `created_at` and `updated_at`.

The nested `external_user_details` object, which holds details about the entity as the platform states them, looks like this in an example 200 response:

```json
{
  "account_status": "active",
  "country": "US",
  "email_hash": null,
  "entity_type": "business",
  "name_hash": null,
  "onboarded_at": "2024-11-02T08:15:00Z",
  "reference_id": "user_12345"
}
```

In that same example, `type` is `"user_profile"` and `enforcement_status` is `"unrestricted"`.